# Which spend limit activity answers your question?

The Claude Compliance API endpoint `GET /v1/compliance/activities` accepts an `activity_types[]` filter. For questions about usage credit spend limits, five types are relevant, and the right one depends on what you want to learn.

| Question | Activity type | Fields to read |
|---|---|---|
| Was a limit set up? | `extra_usage_spend_limit_created` | `spend_limit_id`, `limit_type` |
| Was a limit changed? | `extra_usage_spend_limit_updated` | `spend_limit_id`, `limit_type` |
| Was a limit removed? | `extra_usage_spend_limit_deleted` | `spend_limit_id` |
| Whose increase request was granted, and for how much? | `extra_usage_spend_limit_increase_request_approved` | `requester_user_id`, `amount`, `spend_limit_id`, `spend_limit_increase_request_id` |
| Whose increase request was refused? | `extra_usage_spend_limit_increase_request_denied` | `requester_user_id`, `spend_limit_increase_request_id` |

**Following one limit over time.** Group the created, updated and deleted activities by `spend_limit_id`, the limit's tagged ID. Because it is optional and nullable on each of them, keep a path for records without it.

**Separating kinds of limit.** Read `limit_type` from the created or updated activity. This optional string gives the type of spend limit, such as organization, seat_tier, member, service or group.

**Linking an approval to a limit.** On the approved activity, `spend_limit_id` points to the member's spend limit that the approval created or updated. Its `amount` is the approved limit in minor units (for example cents), and `requester_user_id` is the member who asked, with a value like "user_01HX...". Each of these fields is optional.

**Handling refusals.** A denied activity names the requester and the tagged ID of the denied request, both optionally. Do not choose it to find a figure or a limit, since it has no `amount` field and no `spend_limit_id` field.